**Our build scripts lean on `docker`, `yq` and `rg`. Safe to assume all three work in a Managed Agents cloud sandbox?**

Two of them, yes. `yq` and `ripgrep` (`rg`) are pre-installed in Claude Managed Agents (beta) cloud sandboxes. `docker` is listed too, but with limited availability, so don't treat it as guaranteed in your scripts.

The other pre-installed command-line utilities are:

* **Version control and HTTP:** `git`, `curl`, `wget`
* **JSON:** `jq`
* **Archives:** `tar`, `zip`, `unzip`
* **Terminal multiplexer:** `tmux`
* **Build systems:** `make`, `cmake`
* **Text processing:** `sed`, `awk`, `grep`, `diff`, `patch`
* **Editors:** `vim`, `nano`

The list is for `cloud` environments. With a self-hosted sandbox, the available tools depend on your worker.